Not every refused tool call in Claude Managed Agents was refused by the client. When the session continues without pausing and the agent has been handed an error tool result, the server may have made the denial itself, which happens under the `auto` permission policy. The tool-use event confirms it in two places. Its `evaluated_permission` equals `'deny'`, and the reason, either `'high_risk'` or `'indeterminate'`, sits at `evaluation.evaluated_permission.reason_code`. These calls bypass the confirmation flow, so the client must not send `user.tool_confirmation` for them; doing so is a 400.